Priya runs a small team that built a search tool over the company's annual report. The tool already finds the right paragraph for any question, but employees get the raw paragraph back and have to work out the answer themselves. She wants a written reply instead.

What she is missing is the last step of a retrieval-augmented generation (RAG) pipeline, as taught in the Claude Academy course on Claude with Google Cloud's Vertex AI. RAG means retrieving relevant text and handing it to Claude along with the question. Her vector database, the store that holds and compares embeddings (lists of numbers representing text), returns the most relevant chunk. The final step takes that chunk and the user's question, combines the two into a single prompt, and sends the prompt to Claude. Claude then has the context it needs to generate an informed response.